**The `available` resumption type as a loop condition**

`available` is the type of `stop_details.resumption` that tells an application a paused turn can continue under Resumable Messages (beta, Claude API). While a response has that type, a manual loop repeats three steps:

1. Add the response's `content` to the `assistant` message at the end of `messages`.
2. Set `resumption.token` to the token from that response.
3. Send the request again, changing only the fields that are allowed to change.